**Did the fallback model answer this Claude Fable 5 turn?**

With server-side fallback configured (beta, on the Claude API and Claude Platform on AWS), a blocked Claude Fable 5 turn is retried on Claude Opus 4.8, and an application may want to know when that happened. Searching `content` for `{"type": "fallback"}` blocks falls short, because a sticky-served turn, sent straight to the fallback model after an earlier fallback in the conversation, has none. The per-model usage records give a dependable answer. In Anthropic Python SDK code:

```python
iters = getattr(response.usage, "iterations", None) or []
fell_back = any(
    (i.get("type") if isinstance(i, dict) else getattr(i, "type", None))
    == "fallback_message"
    for i in iters
)
```

The deciding value is a `usage.iterations` entry typed `"fallback_message"`.